**Annotated timeline of a streamed New York weather search**

Below is the event order from Anthropic's sample Messages API stream, in which `claude-opus-5-6` has the web search tool and is asked, "What is the weather like in New York City today?" The events are plain server-sent events, which Amazon Bedrock's `bedrock-runtime` endpoint does not stream. A content block is one piece of the message, and its `index` identifies it.

1. **`message_start`.** Usage stands at `input_tokens` 2679 and `output_tokens` 3. The two cache counters, `cache_creation_input_tokens` and `cache_read_input_tokens`, are both 0. No `server_tool_use` field is present yet.
2. **Index 0, text.** Three `text_delta` events spell out "I'll check the current weather in New York City for you." Before the last one, which holds only the period, a `{"type": "ping"}` event interrupts while the block is still open.
3. **Index 1, the call.** A `server_tool_use` block streams the query.
4. **Index 2, the results.** The `content_block_start` event of this `web_search_tool_result` block already has the results in its `content` array. No `content_block_delta` follows, and `content_block_stop` is the very next event.
5. **Index 3 onward.** The answer begins with "Here's the current weather information for New York". The sample skips the middle, and the last block to close is index 17.
6. **`message_delta`.** Usage now reads 10682 input tokens and 510 output tokens, with both cache counters still 0. The object has gained `"server_tool_use":{"web_search_requests":1}`, the number of searches made.
7. **`message_stop`.** The response is over.

Steps 1 and 6 report different token figures for the same response, and only step 6 reports the search count.